An image pin is the remedy proposed in the fictional runner-infra example of Anthropic's oncall-kit when one CI runner class hits OOM (out of memory) and its image was updated in the window. That pattern usually means the new image raised the memory floor, so the step is to propose pinning the previous image and route to the image owner. The expected resolution window is one pool-recycle, about 20 minutes. If jobs still die on the pinned image, the image wasn't the cause, and triage goes back to the first checks with the scheduler ruled in.